Committing Gmail credentials to a repository has to be avoided when using the Accounting Email Listener, the Python script in the email-agent demo of the anthropics/claude-agent-sdk-demos repository. Two of its files carry sensitive data: the downloaded OAuth credentials in `credentials.json` and the saved authentication token in `token.pickle`. They must stay out of version control. The recommended step is to append their names, plus the tracking file `processed_emails.json`, to `.gitignore`, for example with `echo "token.pickle" >> .gitignore` and a matching command for each of the other two.